**Who can use the `/fire` endpoint**

The `/fire` endpoint, which starts a Claude Code cloud scheduled task (formerly a routine) through its API trigger, is available to claude.ai users only. It is not part of the Claude Platform API surface, even though its URL begins with `https://api.anthropic.com/v1/claude_code/routines/`. Requests authenticate with the bearer token generated for the individual task. Cloud scheduled tasks in Claude Code are in research preview and are offered on Pro, Max, Ultra, Team, and Enterprise plans.